**I'm new to this API. What are the basic calls in Zoom Revenue Accelerator to see my conversations, open one and remove one?**

Three operations of the Zoom Revenue Accelerator API cover that, all relative to `https://api.zoom.us/v2`:

```
GET    /zra/conversations
GET    /zra/conversations/{conversationId}
DELETE /zra/conversations/{conversationId}
```

The first lists conversations and has the operation ID `listAllConversations`. The second, `getConversationDetail`, gets the information for the one conversation whose ID replaces `{conversationId}`. The third, `deleteConversationById`, deletes a conversation by its ID. Reading and deleting share a path, so the HTTP method alone decides which one happens. Matching endpoints under `/iq/conversations` also appear in the Zoom plugin's inventory, where they are marked deprecated.